**How to find the message that produced a Claude-generated file**

The Claude Compliance API lets you trace a generated file, meaning a file the assistant created via tool use, back to the chat message that produced it. The lookup takes two requests and one match.

**Step 1: Retrieve the metadata.** Call the endpoint named "Get Claude-generated file metadata" with the file's ID. Generated-file IDs are opaque strings of a form such as `claude_gen_file_abc123`.

```
GET /v1/compliance/apps/chats/generated-files/{claude_gen_file_id}
```

You receive a `GeneratedFileRetrieveResponse` object. It describes the file without including the bytes.

**Step 2: Read `claude_chat_id`.** This field names the chat that the generated file belongs to, and its type is string or null. Two cases need attention. If several chats use the file, the field gives one of them, so the value is not a full list. If no chat is recorded for the file, the field is null, and the remaining steps do not apply, because the lookup is defined for files whose `claude_chat_id` is set.

**Step 3: Fetch that chat's messages.** Put the chat ID from step 2 into the messages path:

```
/v1/compliance/apps/chats/{claude_chat_id}/messages
```

**Step 4: Match on the file ID.** Look through the messages and compare `generated_files[].id` with the `id` string from the metadata response. The message whose `generated_files` entry carries that ID is the one that produced the file.